**Statuses haven't moved in days: approved, declined or waiting?**

*Asked by a developer:* I poll `GET /v1/user_profiles/{id}` for a customer who applied to Anthropic for Enterprise Frontier Safeguards (EFS). The features still aren't `active`. How do I tell what's happening?

*Answer:* Ask the customer where their application stands, because the response might not show a decline. Polling alone can leave several possibilities open: Anthropic hasn't decided, Anthropic declined, or Anthropic approved and the customer hasn't finished.

That last case is easy to miss. The `storage`, `cmek` and `human_review_exemption` features become `active` only after Anthropic approves the customer and the customer accepts the EFS terms in the Verification Portal. Meanwhile, keep serving them as a customer without EFS.